**Questions and Answers: Claude's Public Explore Page**

*What is on the public Explore page?*
It shows artifacts, the dashboards, calculators and similar things that people make by describing them to Claude. At the December 9, 2026 launch, Anthropic was starting with work from its own people and from a few creators it invited.

*Who decided what gets featured?*
Anthropic chose each featured artifact itself. The company said it wanted the page to feel like a small exhibition.

*How does Anthropic share work internally?*
By its own account, people there share what they're working on all the time. A person posts something in Slack, often unfinished, and coworkers try it, ask how it works and sometimes make their own. Anthropic says many of its projects begin like that. Claude Code was first a short demo that an engineer posted for feedback, and the team that builds artifacts runs its weekly meeting in an artifact.

*If someone copies a public artifact, who owns the original?*
It still belongs to the person who made it. Copies made from the public page don't include saved data.

*Has Anthropic checked what these artifacts do?*
Not fully. Anthropic says it hasn't verified everything they do, and it tells users to check what an artifact can access before connecting their accounts.

*Can a creator have a public profile?*
Users on the Ultra plan can claim a username and make their profile public. The username is permanent once chosen. Team and Enterprise profiles can't be made public. In the EU and UK, neither the public page nor public profiles are available, though an Ultra user there can still claim a username.